**Reading organization rate limits with a gcloud access token**

An access token printed by gcloud can authorize a curl request for your organization's Messages API rate limits. The command substitutes that token into the `Authorization` header and places the Google Cloud project in the URL path, under the `global` location. It is the Google Cloud (Anthropic managed) version of the List Organization Rate Limits call.

```bash
curl https://claude.googleapis.com/v1/projects/$ANTHROPIC_GOOGLE_CLOUD_PROJECT/locations/global/claudeOrganization/invoke/v1/organizations/rate_limits -H 'anthropic-version: 2026-10-21' -H "Authorization: Bearer $(gcloud auth application-default print-access-token)"
```